A skill folder with no `SKILL.md`, or a plugin `name` containing anything other than lowercase letters, numbers and hyphens (kebab-case), fails the structure check for a Cowork plugin. So does a missing or invalid `.claude-plugin/plugin.json`, or one without a `name` field. Any of `commands/`, `skills/`, `agents/` and `hooks/` that the plugin references must exist, with `.json` files for hooks and `.md` files for the other three. Anthropic's create-cowork-plugin skill has Claude run through these checks by hand when `claude plugin validate` is unavailable.